Sign-in prompts that come too often in Claude for Government may trace back to a level that set a member's **Session idle timeout** or **Maximum session length** shorter than you meant. The first setting limits inactivity, and the second limits total time signed in. An administrator needs to see what every level set for one member and which value takes effect. On the admin portal's **Config** page, that view comes from selecting **Compare config across levels** and picking the member.